Every month an operations analyst at a bike-share company builds a ridership report with Claude. Last month's approach went well, and she would like to start from that method again instead of working it out anew.

The CoSens plugin in the Claude marketplace addresses this with its workflow skill. The skill tells Claude to use the CoSens RSI tools, the plugin's tools for this purpose, in two ways: to reuse Recipes before a task, and to learn reusable methods. Recipes are what the CoSens listing describes as learned from completed work. In her case, the reuse belongs at the start, before the new report is begun, and the learning side concerns methods that can serve again later. Workflow is one of four skills in CoSens, alongside document, recall and remember.